Claude 3.7 Sonnet stood out in Semgrep's testing for how it handled a vulnerability in an auto-generated file, meaning a file produced from some other generating source. Bence Nagy, Staff Engineer at Semgrep, said in Anthropic's case study that it was the only model to recognize the vulnerability there and advise developers to fix the generating source instead of editing the output file directly. Nagy credited the model with "remarkable code analysis capabilities with deeper contextual understanding."